# Design note: AWS-shaped values in a Managed Agents session on Amazon Bedrock

We are building a detail view for Managed Agents sessions, fed by the beta Claude API endpoint Get Session (Amazon Bedrock), `GET /anthropic/v1/sessions/{session_id}`. Several fields in its example response hold AWS identifiers, and the view should display them in full.

**Roles.** Two separate objects describe identities, and both point at AWS IAM roles. They do not share a shape. `created_by` has the type `role_actor` and carries `arn` and `role_id`. `execution_identity` has the type `aws_role` and carries `role_arn`. Our parser needs a different key for each ARN (Amazon Resource Name).

**Environment.** The example's `environment_id` is a `bedrock-agentcore` runtime ARN:

```
arn:aws:bedrock-agentcore:us-east-1:111122223333:runtime/example-sandbox-a1b2c3d4e5
```

The column must be wide enough for a value of that length.

**Storage.** The `resources` array in the example contains one entry of type `s3_mount`. It pairs an S3 location (`s3_uri`, plus `region`) with a path, `mount_path`, which is `/mnt/outputs`. The entry also shows `mount_as` as `read_write` and `is_output` as `true`, along with `description`, `instructions`, `created_at`, `updated_at` and an `id` that begins with `sesrsc_`. Because `resources` is an array, the view renders it as a list.

**Model.** The example's `agent.model.id` is `us.anthropic.claude-sonnet-5-5`. We show it with the other three members of `model`: `effort` (`{"type": "low"}`), `speed` (`standard`) and `inference_geo`.